**Finding the final answer and session ID in a Claude Agent SDK event stream**

Python code that needs an agent's finished text, or the ID of its session, can index the last collected event without searching the list by type. Both values live on the `ResultMessage`, as `result` and `session_id`, and that event always closes the stream. The ordering is a guarantee of `receive_response()` on `ClaudeSDKClient`, the Claude Agent SDK's async context manager, which is why `messages[-1]` is safe to use.

```python
async def ask(client, msg):  # client: an open ClaudeSDKClient
    await client.query(msg)
    messages = [m async for m in client.receive_response()]
    return messages[-1].result, messages[-1].session_id
```